Read first, write second: a script that lifts a Claude Enterprise responder's cap for an incident needs the earlier figure on record so it can be restored at the close. In Python, the Spend Limits API supplies that figure through `client.beta.organization.spend_limits.effective.list`, and only afterward does `client.beta.organization.spend_limits.set` apply the larger cap.

```python
client = anthropic.Anthropic()
spend_limits = client.beta.organization.spend_limits

rows = spend_limits.effective.list(user_ids=["user_01JkLmNoPq"], period=["monthly"])
recorded = [row.amount for row in rows if row.scope.type == "user"]

spend_limits.set(
    scope={"type": "user", "user_id": "user_01JkLmNoPq"},
    amount="500000",
    period="monthly",
)
```

The read needs the `read:spend_limits` scope, and the write needs `write:spend_limits`.